**How to Start Using the Rust Analyzer LSP Plugin in Claude Code**

These steps follow the Claude plugin marketplace listing for Rust Analyzer LSP. The plugin brings rust-analyzer, the official Rust language server, into Claude Code, and its purpose is code intelligence and analysis for projects written in Rust.

**Step 1: Install.** The listing names three routes for installation: rustup, Homebrew or your package manager.

**Step 2: Work with Rust files.** After installation, the plugin activates automatically when you work with Rust files.

**Step 3: Ask Claude in plain language.** The listing offers four sample requests:

- "analyze this Rust code"
- "find all references to this function"
- "go to the definition of this struct"
- "check for clippy warnings in my project"

Three of these requests line up with a named feature of the plugin. Asking for references to a function corresponds to find-all-references, which locates where an item is used. Asking for the definition of a struct corresponds to go-to-definition, which locates where an item is defined. Asking about clippy warnings corresponds to the plugin's real-time diagnostics. Those diagnostics come from clippy, the Rust linter, and also from rustc, the Rust compiler. The remaining request, to analyze code, matches the plugin's general purpose of analysis.

Intelligent code completion is also among the features that the listing calls IDE-quality, although none of the four sample requests refers to it.